A sales manager likes the idea of AI-made business cases but worries that her reps will be stuck with output they can't adjust, or that only one person can work on a document at a time. Mutiny, a startup whose Claude-powered agents generate branded sales assets, emphasizes human-agent collaboration in its architecture. "Everything the agent generates is a hundred percent editable in the browser. It can stream in real time, and it's fully multiplayer," said Nikhil Mathew, Mutiny's Co-founder and CTO. "You can have multiple people and agents working together in the same workspace." By his account, a rep could correct a generated headline directly in the browser while a colleague and an agent work on the same asset.